"Give me the notes from the three calls I missed while I was out." is an example of asking Claude to catch up on multiple meetings at once. A similar request, "What did we promise Acme on the last two calls?", prepares a user for the next meeting by looking back at prior commitments. Both prompts, along with the suggestion to search for every meeting on a given topic, come from the Claude marketplace listing of the tl;dv connector, tl;dv being an AI notetaker and meeting recorder.